**Sending Code session metrics and logs to your own collector**

An organization that runs an OpenTelemetry collector can have it receive the metrics and logs that Claude Code produces during Code sessions in Claude Desktop on 3P (third-party). Four configuration keys do the routing, and the app passes them directly to the Claude Code process for every session:

- `otlpEndpoint`
- `otlpProtocol`
- `otlpHeaders`
- `otlpResourceAttributes`